**Q: Migrating to TypeScript with the Claude Code Migration Kit. Do import paths need a rule of their own?**

Yes. The kit's `RULEBOOK.md` template lists the import specifier convention for the target's module system as something to settle in its naming and output paths rules. An import specifier is the path string written in an import statement. The template's own example is TypeScript: with nodenext, `.ts` files must be imported using `./mod.js` specifiers. Its reasoning is short: "decide once or every implementer rediscovers it." Implementers are the agents translating files, and each one reads the rulebook before touching code, so writing the convention there spares every one of them from working it out separately. The instruction applies to whichever target language you choose; TypeScript is only the illustration.